Endpoint URLs for an app that signs people in with Claude, a Beta Service whose endpoints can change, come from a main place and a fallback. The fallback is the list of endpoint URLs in the general "OAuth endpoints and parameters" reference, used when a needed endpoint isn't listed in the main place. The main place, which also states the issuer, supported scopes and signing key location, is the discovery document:

```text
https://identity.anthropic.com/users/.well-known/openid-configuration
```